Developers at a regional newspaper keep pasting long code excerpts into Slack so that Claude can comment on them. The paywall team and the crossword team each have their own GitHub repositories, and the pasting loses context every time.

A Claude Tag Bundle removes the need for that workaround. A Bundle can give Claude access to GitHub repositories, and that access applies wherever the Bundle is attached in Slack. The newspaper can put the paywall repositories in one Bundle and the crossword repositories in another, then attach each where that team works.

The Claude Tag API, a beta available only to Claude Enterprise organizations, lets the newspaper manage those repository lists from its own systems. The point of doing so is that Claude can work with each team's code from Slack. Each repository added must be in a connected GitHub organization where Claude's GitHub App reaches it.